**User status endpoints in the Zoom Contact Center API**

The Zoom Contact Center API has two `status` paths under users, and both take PATCH. The path that includes a `userId` updates the status of that one user. The path without a user ID batch updates user status and has the operation ID `Batchupdateuserstatus`. The Zoom plugin in Anthropic's knowledge-work-plugins repository lists both under the Users tag of its Contact Center inventory.

```
PATCH /contact_center/users/{userId}/status
PATCH /contact_center/users/status
```